**Why `output_config` appears twice in this Python call**

Two effort values show up in the request below to Claude Opus 5.6. The argument `output_config={"effort": "high"}` is the top-level setting and isn't edited. The second value sits in a `system` message after the assistant's reply, so the one-sentence summary is answered at `low`. Here `user_turn` and `assistant_turn` stand for the earlier messages.

```python
client = anthropic.Anthropic()

response = client.beta.messages.create(
    model="claude-opus-5-6",
    max_tokens=4096,
    output_config={"effort": "high"},
    messages=[
        user_turn,
        assistant_turn,
        {"role": "system", "content": [], "output_config": {"effort": "low"}},
        {"role": "user", "content": "Summarize the plan in one sentence."},
    ],
    betas=["mid-conversation-output-config-2026-07-01"],
)
```

This Python SDK pattern is per-message effort, a Claude API beta.